# Five things to check before approving an Anthropic Terraform provider change

The Anthropic Terraform provider manages Claude Platform objects such as workspaces, agents and encryption keys from Terraform configuration. Use this checklist when you review a pull request and its plan.

- [ ] **Is `.terraform.lock.hcl` committed?** `terraform init` picks the newest provider release and writes that choice to this file. With the file in version control, every machine stays on the same release until someone runs `terraform init -upgrade`.

- [ ] **Does each module name the provider source?** Every module that uses the provider's resources or data sources needs its own declaration. If it is missing, Terraform looks for `hashicorp/anthropic` and `terraform init` fails.

  ```hcl
  terraform {
    required_providers {
      anthropic = {
        source = "anthropics/anthropic"
      }
    }
  }
  ```

- [ ] **Is an agent being destroyed or replaced?** Either action permanently archives all of that agent's deployments, and the plan is silent about it. Repointing the deployments in the same apply doesn't save them, because Terraform's default order destroys the old agent first.

- [ ] **Is `external_key_id` being set on an `anthropic_workspace`?** Confirm that it is the right key. An attached encryption key can't be detached or replaced, and the `provider_config` of an `anthropic_external_key` resource can't change once any workspace uses it. A different key means a new workspace.

- [ ] **Does a `moved` block cross resource types?** These blocks change a resource's address only. A type change stops the plan with `Unable to Move Resource State`. For `anthropic_workspace` to `anthropic_beta_workspace`, ask the author to follow the steps on the `anthropic_beta_workspace` reference page in the Terraform Registry.